**Q: Pulled `hwchase17/xml-agent-convo` for a Claude agent. Which placeholders does it have?**

Its template has four variables: `agent_scratchpad`, `chat_history`, `input` and `tools`. One of them, `chat_history`, comes partially set to an empty string. In the Claude Cookbook's Python tutorial "Claude RAG agents with LangChain v1" (March 14, 2024, langchain 0.1.11), printing the LangChain hub prompt shows this at the start:

```
ChatPromptTemplate(input_variables=['agent_scratchpad', 'input', 'tools'], partial_variables={'chat_history': ''}, ...
```

In that tutorial's XML agent, `input` is the user's text, `tools` is a string of tool names and descriptions, `agent_scratchpad` carries tool information formatted as XML, and `chat_history` fills the "Previous Conversation" part of the prompt.